Hold off on saving when an expected storage setting is absent, and hold off on connecting a replacement when your bucket is refused. Either can happen in the Claude Console as you turn on the beta Enterprise Frontier Safeguards for a workspace on Claude Models on Google Cloud (Anthropic managed). The setting to look for is **Safety Case and Transcript storage**. In both situations, contact your Anthropic account team first.